A family-history site lets users watch its research agent work through census and parish records. Between lookups, the page prints the remarks that Claude makes about what it found. Before upgrading to Claude Sonnet 5.6, the developer asks whether that running commentary will look the same.

It will not by default. Those remarks are progress updates, the notes that Claude writes between tool calls, and the Claude API delivers them as `thinking` blocks. Claude Sonnet 5.6 hides the longer ones: any update that runs past a sentence or two comes back as an empty `thinking` block. The text appears only when the request sets the display value to show these updates.

The developer therefore has two options for the upgrade. The site can set the display value so the longer updates are shown, or its page can be prepared to receive `thinking` blocks with nothing in them.